**Personal or team workspace: choices when setting up a project in Claude**

Whether a workspace in Claude is meant for one person or for a team is expressed through visibility: private suits personal use, and public suits team collaboration (sharing within an organization is a feature of Claude for Work, the Team and Enterprise plans). The workspace also gets a name and a description of its purpose and intended outcome. Supplying the name and description and then confirming is how a Claude project is created.